In `prefix_diff.py` output, `messages[0] (user) content[j] changed at char N` signals `first_message_rewritten`, often with `system` listed in `sections`. This Claude API preserved-thinking break means the opening user message no longer matches what earlier `thinking` blocks followed, either because its context was rebuilt from live state or because text was moved out of it. State the context one time and freeze it. Send later changes as an appended message that describes the delta. One exception applies: a file or stored memory that the user wouldn't expect Claude to trust travels only in a `tool_result` block.